The intake form from the `customer-inquiry-intake` skill (Claude for Manufacturing plugin) follows `shared/contracts/intake-form.md`, in exactly the shape the `quote-build` skill consumes. It holds the customer and contact, the RFQ (request for quotation) reference, the dates received and due, and commercial terms as stated: payment, freight, packaging and liability. Each line carries the part and description, revision, quantities with their breaks, material, key specs and tolerances each with its reading basis, finish, certifications, delivery date, estimated annual usage for a repeat part, geometry inputs and geometry path.